Strategic Implications is the closing part of a brief written by the competitive-brief skill in Anthropic's product-management plugin. Its job is to tie the competitive analysis back to product strategy. It asks what to build, accelerate or deprioritize based on the analysis, where to differentiate versus achieve parity, how to adjust positioning or messaging, and what to monitor going forward.